Of the 25-35 charts embedded in an initiation report, four cannot be left out. Two concern revenue: a stacked area chart by product and a stacked bar chart by geography. The other two concern valuation: a heatmap of discounted cash flow (DCF) sensitivity and the valuation football field. This set of mandatory charts is specified for Task 5 of the initiating-coverage skill, which ships in the equity-research plugin of Anthropic's anthropics/financial-services GitHub repository.